# Pairing session: "Why didn't my interrupt do anything?"

Two developers look at a Claude Managed Agents (beta) session. Its agent has started a dynamic workflow run, which spreads a code migration across many threads.

**Ines:** One thread was going in circles, so I sent `user.interrupt` with its ID in `session_thread_id`. It kept going.

**Tomás:** That thread belongs to the run, and an interrupt that names one of a run's threads stops nothing. If you leave out `session_thread_id`, or name the primary thread where the agent itself works, the agent's turn stops.

**Ines:** I tried that next. So the run is over?

**Tomás:** No, neither form ends a run.

**Ines:** Then it's paused. The stream is quiet.

**Tomás:** It might be paused, or it might still be running. Either can happen after an interrupt, and the run's events might not show which.

**Ines:** I want it to finish. Will it pick up by itself?

**Tomás:** Don't count on that. The runs might wait for a `user.message` asking the agent to continue them.

**Ines:** Sent. It returned 400.

**Tomás:** Check why the session is `idle`. With `requires_action`, tool calls are waiting on your client and you answer those first. Sessions with async tools usually accept the message anyway. With `budget_reached`, the message is refused until you raise or remove the session's budget.

**Ines:** It says `budget_reached`.

**Tomás:** Raise or remove the budget, and then send the continue message again.